**Can Inference hooks look at uploads, or only typed prompts?**

Uploads can be checked through file checks, a beta part of Inference hooks for Claude Enterprise organizations. File checks examine files that members upload on claude.ai. With **Check files** on, a `file` event goes to your organization's AI security server (the HTTPS service that returns allow or deny verdicts) for each covered file, before the file is stored. The server sees the file's details, and it receives the whole file if an Owner turns on **Send file content**.

Coverage is narrower than for prompt checks, which apply across all Claude products in your organization. File checks reach only some claude.ai uploads and don't cover every way that content reaches Claude.